One codebase for a pharmacy stock assistant has to run on Claude Opus 5 for some branches and Claude Opus 5.5 for others. The developer maintains an if-statement per model, because requests that make a function call mandatory come back from Claude Opus 5.5 with a 400 error. He also misses the short explanation before each call.

A single configuration solves both problems. Leave the Claude Messages API's `tool_choice` parameter at `auto`:

```json
{"type": "auto"}
```

It works on every model, and it lets Claude think or explain before calling a tool, which a forced response skips. Then choose by goal:

- For a call to a particular tool, ask for it in a `user` message. Claude might still answer directly, so check for a `tool_use` block.
- For tool inputs that match the schema, use strict tool use (`strict: true` on the tool definition).
- For a response in a fixed JSON shape, use structured outputs.